A cardiologist at a teaching hospital wants to draft a study plan for a new implant. She worries that she will have to describe the device again at every stage of the drafting, and that the details will drift between stages.

Anthropic's clinical-trial-protocol skill for Claude Code, in the anthropics/healthcare GitHub repository, addresses this with its opening file, `references/00-initialize-intervention.md`, titled the Clinical Trial Initialization Skill. It starts a new protocol by collecting information about the intervention, meaning the device or drug under study, and then creates a metadata file. All subsequent steps use that file, `waypoints/intervention_metadata.json`, so her description is recorded at the start and read by the later steps. The skill's README warns that the resulting protocols are preliminary and do not constitute official FDA or IRB determination or approval.